**Exposing `orders.find` to Claude takes a rename**

A method called `orders.find` can't keep its dot when it becomes a Claude API client tool, and `find orders` fails on the space. Both `orders_find` and `find-orders` are fine, because they match the pattern `^[a-zA-Z0-9_-]{1,128}$`, which also sets a ceiling of 128 characters. The chosen identifier goes in `name`. Next to it sit a detailed plain text `description` and an `input_schema`, which states the expected parameters as a JSON Schema object. The three fields make up one entry of the request's top-level `tools` parameter.